Server logs are what users of a small monitoring product read all day, so its developer was surprised by the first interface that Claude Opus 4.8 generated: it looked like the website of a country inn. Nothing was broken. With no visual direction, Claude Opus 4.8 falls back on a consistent house style in both web UIs and slide decks:

- a warm cream or off-white background, around `#F4F1EA`
- serif display type such as Georgia, Fraunces or Playfair
- italic accents on individual words
- a terracotta or amber accent color

Editorial, hospitality and portfolio briefs read well in this style. Dev tools like the log viewer do not, and neither do dashboards, fintech, healthcare or enterprise apps. To get a different look through the Claude API, the developer can write a concrete alternative into the prompt, or have the model propose visual directions before building.